**Q: Which effort level for Claude Opus 5? Cost and latency matter.**

Start at `high`, the default for Claude Opus 5, and adjust based on your evals. Effort is the parameter that governs how much the model thinks.

For cost and speed, go down. On Claude Opus 5, `low` and `medium` produce strong quality at a fraction of the tokens and latency of higher settings. Use them liberally as your primary control for token cost and response time, wherever your evals show that quality holds.

For demanding coding and agentic work, go up to `xhigh`. Your eval results on each workload should determine which direction you move from the default.